Lucía works on a laptop and a desktop, and she likes having Claude in one Claude Code session pass notes to a session on the other computer. One day the messages were refused. She is signed in to claude.ai on the laptop, but she had also set that session up with an API key for a side project.

That combination is the cause. Claude Code 2.1.326, released November 16, 2026, changed Claude's messages to a session on another machine so that they were refused when your session uses an API key, auth token, profile or workload identity beside a saved claude.ai login. Having the claude.ai login saved does not lift the refusal. Lucía should check how the sending session authenticates: while it uses any of those four credentials alongside her saved login, its messages to the other machine are refused.